**Swagger in the Claude marketplace**

Swagger is one of the entries in the Claude marketplace on claude.com. Its tagline is "Build, govern, and document APIs," and the page offers an "Add to Claude" option. The idea behind the entry is that a person works with their APIs and documentation through natural conversation.

The three verbs of the tagline give a convenient way to sort what the listing claims Swagger can do.

*Build.* According to the listing, Swagger generates APIs from natural language. It also lets a user explore and search their API library, meaning the collection of APIs they already have, with full context.

*Govern.* The listing says that Swagger validates specifications against organizational governance policies. Validation is paired with repair: Swagger is described as able to automatically standardize and fix APIs that are non-compliant.

*Document.* For the last verb, the listing states that Swagger can create, manage and publish documentation portals and API definitions.

Read together, these claims cover an API from first draft to publication. A user can describe an API in ordinary words and have it generated, check the specification against the policies of their organization, have non-compliant parts standardized, and publish a documentation portal. The listing presents all of this under one mode of use, which is conversation.